The head of quality at a medical device maker is wary of new AI tools. She wants to know whether a vendor that adopts the newest models will let accuracy and record-keeping slip. When she reads about Bluenote, which uses Claude to build AI agents for life sciences operations, she finds its CEO and Founder, Fatima Sabar, addressing that point in Anthropic's Bluenote case study. Sabar said: "Partnering with Anthropic means we can bring the most advanced AI capabilities into life sciences operations—while holding to the highest standards of accuracy, traceability, and quality." Sabar's claim is that the partnership gives Bluenote both things at once: advanced capabilities and those three standards. In her notes, the quality head lists accuracy, traceability and quality as the standards Sabar names, and marks the statement as the CEO's own.